Months ago, an insurance-claims summarizer got a refusal handler built on the Claude API's general rules for refusals and fallback. The team has since turned on Resumable Messages, the beta feature (header `resumption-2026-10-08`) that uses tokens to continue a turn, and now two sets of rules seem to cover the same event.

For a request that enables Resumable Messages, the feature's own refusal rules apply in two situations: at a `refusal` stop, and whenever the request uses server-side fallback, where a fallback model steps in after a refusal. Where those rules differ from the general ones, the Resumable Messages rules take precedence.

One difference affects the handler directly. The resumption token replaces the fallback credit token and gives the same credit, so at a refusal the handler should read `stop_details.resumption` and branch on its type.